**Q: Uh-oh. I ran the Docker Compose backup load for self-hosted Claude Managed Agents and it printed `DROP DATABASE`. Did I just wipe production?**

No. That line comes from the statement `DROP DATABASE IF EXISTS ${POSTGRES_DB}_restored`, which targets the second database that receives the backup, not your current one. The load command drops and creates that `_restored` database before it loads the backup into it.

The output is also how you judge the result. A successful load prints `DROP DATABASE` and `CREATE DATABASE` with no error after them. If an error does appear, fix its cause and run the same command again.